**Our team writes Rust and has some Postgres extensions we'd like on MySQL. Does the VillageSQL extension builder fit, or is it C++ only?**

It is not limited to C++. The vsql-extension-builder skill in the VillageSQL Skills plugin supports VillageSQL extensions in both C++ and Rust, with C++ as the default. Porting is also within its scope: the plugin's Claude marketplace listing says the skill is commonly used to port PostgreSQL extensions to MySQL, and it has a dedicated porting guide for that work. VillageSQL, the target of these extensions, is MySQL with extensions.